# Reviewer's Checklist for a Memo Produced by `/ip-legal:fto-triage`

Use these checks to compare a freedom-to-operate (FTO) triage memo with the rules of the skill that produced it. The skill is `/ip-legal:fto-triage`, from the ip-legal plugin in Anthropic's claude-for-legal repository, and it looks for patents that could block a product, process or feature.

- **Is each flag specific?** The skill calls for technically precise writing that moves element by element. Every flag should point to a claim element or a known patent.
- **Is the body free of hedging?** Guardrails at the top and bottom of the memo are meant to handle scope. In the skill's words, "the analysis does the analysis."
- **Can a reader answer three questions afterwards?** These are what the triage looked at, what it didn't look at, and what the next step is.
- **Has the memo avoided choosing a claim construction?** Construction is the interpretation of a claim's wording. Where the result depends on it, the memo should flag the term and set out both plausible constructions. Selecting one of them breaks the rule.
- **Does it stay on patents?** Trade-secret and trademark analysis are not handled by this skill. Those subjects belong to `/ip-legal:infringement-triage`, run with the right mode.
- **Is the audience correct?** The skill treats the memo as a privileged research document, and it does not quote its outputs to counterparties or non-privileged audiences.

The second and fourth checks are compatible. A memo that names a disputed term and states two readings of it has made a specific flag tied to a claim element, which is what the tone rule asks for.